A paralegal inherits responsibility for her team's AI Governance plugin and wants to know which files Claude actually read at setup and how old they were.

The answer sits in the Seed documents table near the end of the practice profile, which the cold-start-interview skill writes in Anthropic's `ai-governance-legal` plugin (claude-for-legal repository). Seed documents are the company's existing materials that the plugin learns from. The table's header is:

```markdown
| Doc | Location | Date reviewed | Notes |
```

Five document types have rows: the AI / acceptable use policy, a reference impact assessment, a key vendor AI agreement, the model inventory, and the allowlist / blocklist. The notes placeholders suggest a policy version or "none — baseline used", the feature or use case the assessment covered, the vendor's name, and the number of systems inventoried as of a date.